"Should I lead with my degree or my last job?" a user asks a résumé coaching app. Claude Fable 5 responds with a tour of layouts and trade-offs and never picks one. The developer has been trimming such replies in code.

Claude Fable 5 can overplan when a task is ambiguous, and this prompt counters it:

```text
When you have enough information to act, act. Do not re-derive facts already established in the conversation, re-litigate a decision the user has already made, or narrate options you will not pursue in user-facing messages. If you are weighing a choice, give a recommendation, not an exhaustive survey. This does not apply to thinking blocks.
```

The first sentence tells the model to proceed once it knows enough, and the third asks for one recommendation. The closing sentence exempts thinking blocks.